**Q: New to the Claude API here. I'm using adaptive thinking, and in one conversation Claude thought on the first turn but not on the second. Did I break something?**

That pattern is normal. Thinking is the reasoning Claude does before it answers, and adaptive thinking means Claude determines, request by request, whether to do it. It doesn't think every time. A single conversation can therefore mix turns that have thinking with turns that have none, as yours did. The kind of question matters: Claude thinks little about a lookup or a short label. Effort also plays a part, since that setting includes how often and how deeply Claude thinks. Write your code so that it copes with both kinds of turn.